Before a support chatbot built with Claude can tell a customer about a product, such as insurance coverage for an electric vehicle, the relevant details have to be present in Claude's context. Developers planning the product information task should therefore consider how those details will reach Claude. Meeting that requirement might imply the need for a retrieval-augmented generation (RAG) integration.